**Q: I'm new to Claude Code and it seems stuck on my office network. How do I tell whether it can reach the API at all?**

Run this in your terminal:

```
claude doctor
```

Claude Code 2.1.331, released November 23, 2026, added an API connectivity section to the `claude doctor` command. That section reports whether the API can be reached and gives the HTTP status or the error. When the connection wasn't tested, it says why.

If your output has no such section, run `claude --version` and confirm that you are on 2.1.331 or later.